**Q: How do I drop a channel-level override in Claude Tag so the channel follows the workspace again?**

Send `null` for that setting. In the Claude Tag API, which is in beta for organizations on a Claude Enterprise plan, a `null` value takes the setting back to the value from the Slack workspace or from the **Slack** page in Claude Tag settings. To undo a model override, for instance, POST this body to `/v1/organizations/claude_tag/slack_channels/$CHANNEL_ID`, where `CHANNEL_ID` is the channel's `slch_` ID:

```json
{"settings": {"model": null}}
```

The one setting that can't be cleared is `reply_mode`, which controls when Claude replies. For that one, send `{"type": "automatic"}`.